**The `max_tokens` stop reason in the Claude API**

A `stop_reason` of `max_tokens` on a Claude API response means that Claude stopped sampling because it reached the `max_tokens` limit of the request. `stop_reason` is the response field that explains why generation ended, and `max_tokens` is the request parameter that caps the output length. Text returned with this stop reason can break off partway through what was asked for. In the Anthropic Python SDK the check looks like this:

```python
# message comes from client.messages.create(...)
print(message.stop_reason)
# max_tokens
```